**Worked example: Acme prepares a Google Cloud bucket for EFS**

Acme uses Claude Platform and has access to Enterprise Frontier Safeguards (EFS, beta). It wants customer-owned storage, which keeps Sealed Safety Data in Acme's own bucket. Its project number is `123456789012`, domain-restricted sharing is on, and `constraints/iam.allowedPolicyMemberDomains` applies to the project.

**Policies.** That constraint lists nothing smaller than a whole organization. Acme could lift it from the project, apply, and restore it, but it would have to repeat this at every later apply that adds or replaces a grant. Acme takes the other option. It enforces `constraints/iam.managed.allowedPolicyMembers` on the project with its own organization and the required accounts, then overrides the domain constraint.

Seven of those accounts are Anthropic's, all ending in `@anthropic-storage-us.iam.gserviceaccount.com`: `anthropic-efs-review`, `anthropic-efs-transcripts`, `anthropic-efs-verify`, `anthropic-efs-media-erasure`, `anthropic-efs-maintenance`, `anthropic-efs-read`, and `anthropic-efs-ingest`. The project's own Cloud Storage service agent completes the list.

**Dialog values.** In the Claude Console's **Connect storage** dialog, an Organization Admin enters the project number and the new bucket name `acme-claude-retention`, then keeps the region `us-east5`. She rereads all three before clicking **Continue**, because a later correction means deleting the storage destination (Anthropic's record of the bucket) and connecting again.

**Terraform.** She selects **Terraform**, and this time enters the project's ID. She saves `customer-bucket-setup-gcs.tf` in an empty folder and runs the setup commands there. The two `terraform` commands appear in the dialog with Acme's values already filled in.